**The four components that ship with the commerce-agents merchant agent**

Metrics, a digest, a preview of a staged change, and suggestions: these four things each have a ready-made component in the anthropics/commerce-agents reference merchant agent, which serves operators in their back office. The matching names are `present_metrics`, `present_digest`, `present_change_preview` and `present_suggestions`. Anthropic's commerce-merchant-operations skill calls this set the built-in components and places them in `merchant_agent/enrichment.py`.